**Environment check in competitive-analysis**

The `competitive-analysis` skill in anthropics/financial-services, which builds competitive landscape decks, works in two environments. In the PowerPoint add-in the deck is open live, and slides are built directly into it. In chat, the output is a generated `.pptx` file, or slides built into a file that the user uploaded. The skill instructs Claude to work out which environment it is in before starting, explaining that "the mechanics differ, the workflow doesn't". The rest of its guidance applies in both.